**How to find the right reference when working with Claude in Apple's Foundation Models framework**

Three layers are involved when a Swift app calls Claude through the Claude for Foundation Models package, and each has its own reference. Match the question to the layer.

**1. For the framework's types, go to Apple.** `LanguageModelSession`, `@Generable`, `Transcript` and `Tool` belong to Apple's framework. This code uses Apple's surface even when Claude is the session's model:

```swift
@Generable
struct Trip {
  @Guide(description: "Destination city") var destination: String
  @Guide(description: "Length in days") var days: Int
}

let response = try await session.respond(to: "Plan a trip to Tokyo.", generating: Trip.self)
```

Apple's Foundation Models documentation at https://developer.apple.com/documentation/foundationmodels covers these names and the rest of the framework.

**2. For the package itself, go to GitHub.** The repository https://github.com/anthropics/ClaudeForFoundationModels contains three things: the source, a runnable example, and the issue tracker. The code is licensed under Apache 2.0.

**3. For the underlying API, go to the Claude API reference.** It covers the Messages API, which the package uses to reach Claude. On the Claude API the integration is supported through that API for all models, in beta.

**4. Check that a feature crosses the layers.** Finding a capability in the Claude API reference does not mean a Swift session can use it. The package surfaces what Apple's provider protocol can express, and features without a representation there stay out of reach. Prompt caching is one partial case: it happens automatically, with no control over TTL or breakpoint placement.